Elin, a backend developer, wants a firm ceiling on how much reasoning the model does before answering in Claude Code. Typing "keep it brief" into prompts gives her no number to rely on.

`MAX_THINKING_TOKENS` sets a fixed token budget for extended thinking. It applies to models that aren't using adaptive reasoning.

```bash
export MAX_THINKING_TOKENS=8000
claude
```

Claude Code keeps the budget between 1,024 and one token below the request's max output tokens, a limit tied to `CLAUDE_CODE_MAX_OUTPUT_TOKENS`. With the variable unset, Claude Code uses that upper limit, so Elin's value of 8000 can only lower the budget or leave it as it was. For quick mechanical edits she can set `0`, which turns thinking off on the Anthropic API for models that allow it.